An investigator in a payer's special investigations unit suspects that a supplier kept billing for patients who had already died, and she asks which piece of data makes that check possible. The healthcare fraud-detection skill in Anthropic's anthropics/healthcare repository relies on the `members` table of its canonical claims schema. That table has one row per person, with `bene_id` as the primary key. Its `dob`, `dod`, `sex` and `zip` columns are taken straight from the payer's member master. The `dod` column, the date of death, drives the after-death check in D3, one of the skill's deterministic detectors. The remaining fields serve as context for the adjudication and synthesis stages. For her case, the column to confirm during onboarding is `dod`, loaded from the member master rather than from the claims themselves.